`scheduler.max_concurrent_turns` must be at its default for the usual concurrency numbers of self-hosted Claude Managed Agents to describe your server. Those numbers are up to 128 workflow agents at once plus 128 other turns, counted for each server. Workflow agents are the ones started by a script that an agent writes with dynamic workflows, which are in beta. If someone on your team has changed the setting, don't assume that either 128 still applies.